"When does the agent actually begin?" asks a developer who is drawing a sequence chart for a veterinary clinic's appointment-summary tool. She wants to set things up when a pet checks in, but have the work wait until the vet finishes dictating notes.

Claude Managed Agents (beta) separates those two moments. A session, which is an agent instance within an environment, follows a two-step lifecycle. The first step creates the session. The second step sends it a user event, and that event is what starts the work. Her tool can therefore create the session at check-in and send the vet's notes as a user event afterward.

For walk-in cases where the notes already exist, the two steps collapse into one call. She passes the opening event in `initial_events` when creating the session. The field is spelled `initialEvents` in Java and PHP, and `InitialEvents` in C# and Go.